**AI Search Visibility by Markifact**

AI Search Visibility by Markifact is a plugin listed in the Claude marketplace on claude.com. Its stated job is to measure and improve AI search visibility in Claude. The term refers to how a brand shows up in the answers that AI assistants and AI search features give. Markifact's listing describes the plugin as built around the company's AI Search Visibility MCP, which looks at brand answers, AI citations, AI crawlers and clicks.